**Input charges that grow with each round of reasoning**

A tutoring session runs thirty turns, and its input bill on Claude Sonnet 5.6 is higher than the same session's on Claude Haiku 4.5, Claude Sonnet 4 or Claude Sonnet 4.5. One reason can be the model's own past reasoning, which later requests carry and which is billed as input. Claude Sonnet 5.6 does provide more space, with a bigger context window and a higher output limit than those models. The cost factor to account for is thinking from earlier turns that stays in context.